Claude Tag's Amplitude connector is verified by asking Claude a question in a channel where the connector is on. Start a new thread and send a message like this one:

```text
@Claude can you reach Amplitude? List a few of our event types.
```

Once the connector is live, Claude replies with event types from Amplitude. The test is the same for the API key route and the Amplitude sign-in route.